**My Claude app tags each support ticket with one of six categories. Does the eval need an LLM judge?**

No. A label from a fixed set is a constrained output, so a programmatic check is the right grader: compare the label with the expected one in code. Such checks are deterministic and free. The same family includes exact match, contains-substring, validating JSON against a schema, confirming that code compiles, and running a test. They suit numbers, closed-set labels, structured data and pass/fail results, where the check measures the answer and not the phrasing.

The limit is free-form prose. If the app also writes a reply to the customer, many different wordings are valid and a programmatic check turns brittle. Grade that output with a model judge instead.